**How to get started with plugins in Cowork**

These steps describe Anthropic's Cowork as it stood when plugin support was announced. A plugin is a package of skills, connectors, slash commands, and sub-agents that specializes Claude for a job.

**1. Check access.** At the announcement, plugin support was available as a research preview for all paid Claude users.

**2. Find a plugin.** Anthropic's open-source plugins can be installed directly from Cowork. The full collection can be browsed on Anthropic's website, and developers can also get the plugins on GitHub.

**3. Pick a starting point.** Two of the plugins are not named for a particular job function. Productivity manages tasks, calendars, daily workflows, and personal context. Enterprise search finds information across a company's tools and docs.

**4. Customize it.** Anthropic suggests adjusting each plugin using Claude so that it suits you and your team. Every component is file-based, which according to Anthropic makes plugins easy to build, edit, and share.

**5. Build your own if nothing fits.** The Plugin Create/Customize plugin creates and customizes new plugins from scratch. Cowork lets you upload your own plugin, and that plugin can be one built using Plugin Create.

**6. Know where it is stored.** At the time of the announcement, plugins were saved locally to the user's machine. Anthropic said that better support for org-wide sharing and management, such as private plugin marketplaces, was coming in the weeks ahead.